`mcpServerName(...)` is the setter on the `BetaMcpToolset` builder in the Anthropic Java SDK. The built toolset is passed to `.addTool(...)`, and the same Claude API request also calls `.addMcpServer(...)`. These two calls together make up the MCP connector. The connector is a beta feature, so the request is sent with `client.beta().messages()` and uses types from `com.anthropic.models.beta.messages`.

```java
.addMcpServer(...)
.addTool(BetaMcpToolset.builder().mcpServerName(...).build())
```